# Recipe: find a Claude Tag domain entry when you know only the host (Python)

**Problem.** You remember that a Claude Tag Bundle has a domain entry, an allow or block rule, for `status.example.com`, but you don't have the entry's ID.

**Solution.** Walk the list, compare hosts, and retrieve each hit. The Claude Tag API is a beta for Claude Enterprise organizations, and reading takes an Enterprise Admin API key with `read:claude_tag`.

```python
import anthropic

client = anthropic.Anthropic()
bundle = "capp_011CZkZjLP1cWxj5EtMmdgbq"

domains = client.beta.organization.claude_tag.bundles.domains.list(bundle)

for domain in domains:
    if "status.example.com" in domain.match.hosts:
        entry = client.beta.organization.claude_tag.bundles.domains.retrieve(
            domain.id,
            bundle_id=bundle,
        )
        print(entry.id, entry.match.hosts)
```

**How it works.** `list` returns a paginated result with the newest entries first, and the `for` loop requests more pages as it needs them. `retrieve` takes the entry's ID, which starts with `apr_`, as its first argument and the Bundle's `capp_` ID as `bundle_id`.

**If the loop prints nothing,** consider two explanations:

- A wildcard host may cover the name. Wildcards are how an entry matches subdomains, and the exact string comparison above won't recognize one. Print every entry's hosts and read them.
- A credential may be what allows the host. Such hosts never appear in the domain list, so read the Bundle's credentials next.

**If the loop finds an entry,** look past `hosts`. The `match` object also has `ports`, `methods`, `path_patterns`, and `condition`, and path patterns may limit the entry to part of the host. Check `read_only` before planning an edit: the list takes in entries added in claude.ai, and the API can't update or delete an entry that is read-only.